An antibody scientist newly assigned to a miniprotein project wants to reuse the pass/fail developability rules she knows and stamp each design accordingly. The binder-gauntlet skill in Anthropic's anthropics/life-sciences repository advises against that. It states that there is no validated computational developability gauntlet for miniproteins and that antibody rules such as TAP do not transfer. For that reason it gives a pass or fail only where the literature provides a threshold, and `references/thresholds.md` records where every pass mark comes from. Everywhere else it tells Claude to show descriptors, compare them to reference proteins if any are available, and not invent cut-offs. Where no published threshold exists, the scientist should expect measured values set against references instead of a verdict.